**I maintain an MCP host. Is conformance only something app authors deal with, and who writes the integration docs I'd need?**

Conformance applies to you as well. The MCP Apps Working Group, which maintains the official Model Context Protocol extension for interactive user interfaces, defines conformance requirements for both apps and hosts. Its conformance work also includes compatibility tests and app validation. Documentation is in the same group's scope, and it spans API references, authoring guidance, host integration guidance, starter resources, and examples. For a host maintainer, the host integration guidance is the most direct match, whereas the authoring guidance addresses people who write apps.